**Choosing the device for an Auto mode check test**

Months ago, Mariam, an IT administrator at a university, switched off the provider's review of Claude's actions for all staff. She now wants to try her updated gateway on one laptop without changing everyone's setup.

A test of Auto mode checks in Claude Desktop has to run where **Server-side Auto mode checks** (`inferenceGatewayAutoModeServerChecks`) is on. Current versions have it on by default, but Mariam's fleet has it off, so she turns it on for a single test device. That laptop should not be signed in to an Enterprise Admin Console organization, because the console can't limit the setting to a group. If her configuration comes from a profile, she edits only that device's profile. If it comes from a bootstrap server, she changes only the response for that device's user.